**We're a Claude Enterprise org and already have a Compliance Access Key. I assume getting Claude in Chrome transcripts means requesting a new credential. Right?**

No new credential is called for. Anthropic's September 18, 2026 changelog entry tells Claude Enterprise organizations to use their existing Compliance Access Key, the credential for the Compliance API, with the `read:compliance_user_data` scope. The transcripts of Claude in Chrome sessions are returned by the Compliance API's local session endpoints. So the item to confirm is the scope: the request uses your current key with `read:compliance_user_data`. Retrieval of Claude in Chrome transcripts was announced as a beta feature for Claude Enterprise organizations.